Diagnostic traces from Claude for M365 hold a few details about Claude's scripts and failed tool calls. For an Office.js script that Claude asks to run in the Excel add-in's chat, including some that the user then declines, a trace records whether the script's text contains `.charts`. For a failed tool call in any add-in, where the error reports them, it records the Office API's error code, from a fixed list or `other`, and whether the error came from a chart object. These fields contain only those fixed values, never the script or the error's text.